An internal IT helpdesk bot keeps answering outage questions from memory, even though it has a tool that can check whether a service is down. The tool's description reads only "Service status."

The place to fix this is the `description` field of the tool definition. With the Claude API, Claude relies heavily on descriptions to understand when and how to use a tool, so two words give it little to go on. A detailed description says what the tool does and is prescriptive about when to call it. On recent Opus models, which reach for tools more conservatively, trigger conditions in the description measurably raise the rate of calling a tool when it should be called. Each property needs its own description too.

```json
{
  "name": "get_service_status",
  "description": "Get the live status of an internal service. Call this when the user reports an outage or asks whether a system is down.",
  "input_schema": {
    "type": "object",
    "properties": {
      "service": {
        "type": "string",
        "description": "Service name, e.g., VPN"
      }
    },
    "required": ["service"]
  }
}
```